**The `CLAUDE_CODE_ADDITIONAL_DIRECTORIES_CLAUDE_MD` environment variable**

`CLAUDE_CODE_ADDITIONAL_DIRECTORIES_CLAUDE_MD` makes Claude Code load CLAUDE.md and `.claude/rules/` files from a directory added with the `--add-dir` flag or the `/add-dir` command. Set it to `1` when starting the session:

```bash
CLAUDE_CODE_ADDITIONAL_DIRECTORIES_CLAUDE_MD=1 claude --add-dir ../shared
```

The variable has a clear limit. It has no effect on directories listed in the `additionalDirectories` setting, whose CLAUDE.md and rules files do not load.